A back-end developer for a recruiting platform already has Claude API calls working as his service account. Now he is writing the server-side calls to `auth.claude.com` that let an employer agree to pay for its own usage, and he needs to know what credential those calls carry.

Linked billing, in beta on the Claude API, uses a client assertion for requests to `auth.claude.com`. A client assertion is a JWT issued by the developer's own identity provider for the OAuth app's **Expected audience**. He asks his identity provider for a token with that audience. Anthropic's sample code for Linked billing accepts it in one of two ways: some samples read it from the file that `CLIENT_ASSERTION_FILE` names, and others have the placeholder `YOUR_CLIENT_ASSERTION_JWT`, which he replaces with the JWT itself.